Getting an instruction into CLAUDE.md, the persistent instruction file for Claude Code, takes either an explicit request such as "add this to CLAUDE.md" or a manual edit of the file, which the `/memory` command can open. Simply asking Claude to remember something has a different destination. A request like "always use pnpm, not npm" is stored among the notes Claude keeps for itself across sessions, known as auto memory.